Did the agent hand out one document per worker, or group documents by topic? The division of labor in a run can be reconstructed without seeing the plan itself: the stage names and descriptions give the outline, and each worker's starting input gives its share. In Claude Managed Agents (beta), where the agent-written plan is a dynamic workflow, the outline for the run and its phases is in the `workflow_run.created` event, and the starting inputs are found on the run's threads. Neither requires a paid turn.